**Q: I noticed a /usage command in Claude Code. What is it, and why did Anthropic add it?**

`/usage` is a slash command that helps you understand your Claude Code usage. Anthropic announced its release in the guide "Using Claude Code: session management and 1M context," published April 15, 2026 and written by Thariq Shihipar, a member of technical staff at Anthropic who works on Claude Code.

According to the guide, conversations with customers informed the feature. One theme kept recurring in those calls: users varied widely in how they managed their sessions, especially after the update that brought 1 million context to Claude Code. The guide goes on to give practical advice on sessions, context and compaction.